A newsroom's research agent piles up search results, and its developer is choosing among three cleanups: clearing old results, summarizing the history, or shortening results in his own code.

Anthropic measured all three with an issue-triage agent on an earlier model without preserved thinking. On a 20-issue run they saved little or nothing, and context editing (clearing stale tool results) added 73% to the cost. On a run with 2.6 times the tokens, compaction saved 32% and context editing changed nothing. An application-side prune saved 39%. At each task boundary it replaced every search result over 2,000 characters with a one-line extract.

The prune result doesn't carry over to models with preserved thinking, including Claude Haiku 5.5, Sonnet 5.5, Opus 5.5 and Fable 5.2. There, editing an earlier turn invalidates the thinking blocks after it and can bring a 400 error. On those models, long research sessions should use server-side compaction.